**Timeline: The Early Stages of the employment-legal Setup Interview**

The cold-start-interview skill configures the employment-legal plugin in Anthropic's claude-for-legal repository. Its opening stages run in this order.

**Part 0: the connection check.** After asking who will use the plugin and in what practice setting, Claude is to test the plugin's connectors. An entry in `.mcp.json` shows only that a connector is "available"; it counts as "connected" when it actually responds. The test is a call to a simple MCP (Model Context Protocol) tool like a list or search, and ✓ is reserved for a successful response. The skill forbids a ✓ based on configuration alone, on the grounds that mixing up the two conditions destroys trust.

**End of Part 0: the config write.** Three sections go into the plugin's config CLAUDE.md, immediately after its first section and following the template in `${CLAUDE_PLUGIN_ROOT}/CLAUDE.md`:

```
## Who's using this
## Available integrations
## Outputs
```

Every skill in the plugin takes its work-product header choice and its feature-fallback behavior from these sections.

**Part 1: the footprint (2-3 minutes).** Before mapping where employees work, the interview asks what the company does. The skill ranks this as the single most important context, noting that a SaaS vendor, a hardware distributor and a services firm have completely different playbooks. The user may link to the company website, "about" page, Wikipedia article or latest 10-K, or state in a sentence what is sold, to whom, and whether by direct sales, channel, marketplace or subscription.

**Part 2: the review triggers.** The user is invited to spend about 3-4 minutes setting positions, so that hiring-review, termination-review and policy-drafting apply that user's stance and fallbacks. Skipping is allowed. Those skills then use defaults and say so when they hit an unset position.